Anything a client wants to tell a Claude Managed Agents session, whether a new user message, an interrupt, or a tool result, travels as an event. Over HTTP, the client delivers these events with a POST to `/v1/sessions/{id}/events`. Python developers reach the same endpoint through the SDK's beta method `client.beta.sessions.events.send`, as in this call with one event:

```python
client.beta.sessions.events.send(
    session.id,
    events=[
        {
            "type": "system.message",
            "content": [
                {"type": "text", "text": "The user's current timezone is America/New_York."},
            ],
        },
    ],
)
```

The `system.message` type used here works only when the agent's primary model supports it.